A developer at a game studio is moving from the dialogue team to the tooling team. The studio's IT administrator needs her out of one team's area in Claude Console and into the other's, while she remains part of the company's organization.

The Admin API's workspace member calls do that. In the Python SDK (`anthropic>=1.1.0`, admin credential required), the administrator adds her to the new workspace with a workspace role:

```python
client.beta.organization.workspaces.members.add(
    workspace.id, user_id=teammate.id, workspace_role="workspace_developer"
)
```

Here `workspace` is the tooling team's workspace and `teammate` is her user record from `users.list()`. If her role there changes later, `members.update()` sets the new one. For the old team, `members.remove()` drops her from that workspace without touching her organization membership. Offboarding her from the organization would be a different call, `users.remove()`.